**Is it one Cargo feature per cloud module in the Anthropic Rust SDK? My count of features and modules doesn't line up.**

Your count is right to differ: five features turn on six modules under `anthropic::platforms`. The `bedrock` feature covers two of them.

| Feature | Module | Platform |
| --- | --- | --- |
| `bedrock` | `bedrock_mantle` | Amazon Bedrock (`bedrock-mantle`) |
| `bedrock` | `bedrock` | Amazon Bedrock (`bedrock-runtime`) |
| `aws` | `aws` | Claude Platform on AWS |
| `vertex` | `vertex` | Claude Models on Google Cloud (Google managed) |
| `google-cloud` | `google_cloud` | Claude Models on Google Cloud (Anthropic managed) |
| `foundry` | `foundry` | Microsoft Foundry |

Watch the spelling for the Anthropic managed Google Cloud option, where the feature has a hyphen and the module has an underscore. Enable a feature in this beta SDK with `cargo add anthropic --features <feature>`.